**`meeting_assistant_updated` and trusted guest types**

`meeting_assistant_updated` is a Claude Compliance API activity type for the Claude Meetings assistant, which takes part in meetings on a member's behalf. It covers the assistant joining a meeting, not joining or leaving it, being asked to pause or resume, and being told whether to treat an external guest as a colleague in the meeting. `meeting_trusted_guest_added` and `meeting_trusted_guest_removed` record a member adding an external guest to, or removing one from, their list of trusted guests for meetings. All three appear in `GET /v1/compliance/activities`.